A full Compliance API sandbox consists of a Claude Enterprise sandbox organization and a Claude Console organization, linked under the same parent. This pairing lets a team test every endpoint using two key types. An Admin API key exercises the Activity Feed. A Compliance Access Key exercises the chat, file, project, and session endpoints. Enabling the Compliance API on test organizations follows the same process as on production organizations.